**Decision guide: sizing and reviewing an input set for a Claude app eval**

Two needs pull on the input set of an eval for a Claude-powered app: a person has to review it, and the score has to resolve the differences that matter. These questions settle most cases.

**Will the eval be used for hill-climbing?** Hill-climbing means iterating on the app and using the score to judge each change. If that is the plan, the number of cases a person can comfortably read is not a sufficient guide. The size also has to follow from the improvement the developer hopes to detect.

**More cases or more repetitions?** Either reaches the same resolution. One design uses at least fifty inputs and sets aside a randomly chosen held-out slice. The other keeps fewer inputs and runs each more times.

**Has the set grown well beyond a hundred?** At that size a full read will not happen in practice, which undercuts the approval step. Have the reviewer read a stratified sample, drawn across the kinds of cases in the set, and apply programmatic checks to everything else.

**Did the inputs come from production?** Then approval carries a second question: whether the owner accepts this specific set living in the repository.

**Does the reviewer want a browser view?** Text from transcripts, tickets and logs is untrusted, and a self-authored HTML page can end up running a `<script>` that arrived in a ticket. In the `/claude-api build-eval` workflow, cases in the results row shape go through the report builder, which escapes, sanitizes and sandboxes them in `report.html`. Markdown is the alternative.